**`server_tool_use` blocks from the tool search tool**

A `server_tool_use` block records Claude's call to the tool search tool in a Claude API response. Its ID has the form `srvtoolu_...`. Anthropic's servers run the search, so the developer never returns a `tool_result` for that ID; the API rejects a request that does. Tool search, which finds and loads tools on demand, is available on Claude 4.5 and later models. A JSON example:

```json
{
  "type": "server_tool_use",
  "id": "srvtoolu_01ABC123",
  "name": "tool_search_tool_regex",
  "input": { "pattern": "weather", "limit": 10 }
}
```